**Does a recipient need a Claude account to open a shared artifact?**

A recipient must sign in to Claude when an artifact was shared with them specifically or with an organization, and organization-wide sharing admits only people signed in to that organization. To reach someone who has no account, the option to choose is "Anyone with the link," since most artifacts shared that way need no sign-in. It isn't universal: certain artifacts hold back some or all content until sign-in, sheets and older docs open only for signed-in people, and legacy artifacts follow their own rules.